# Preflight checklist for Resumable Messages

Resumable Messages (beta, header `resumption-2026-10-08`) lets Claude continue a long response in a later request by means of a resumption token. The checks below apply whether the application sends tokens back by hand or the SDK resumes on its behalf.

**Where do the credentials come from?** On the Claude API, a developer can sign in interactively with the CLI, and requests then take their access token from that sign-in. Other credentials are also possible. On a cloud platform, requests use the credentials of that platform. Cloud platforms also have rules of their own for this feature, and some of them prevent a lost token or a higher cost, so they are worth reading before the first request.

**Will the client wait long enough?** The server timeout is one of the points at which the API can pause a turn. If the HTTP client caps the duration of a whole request, that cap should be equal to or higher than the server timeout. With that setting, the client is still waiting when the response arrives. Automatic resuming in the SDK does not remove this requirement.

**How much may one turn spend?** Every request that the API serves is billed, and that includes retries. A single turn can pause many times, so the application should set a budget for the turn before it starts resuming.

**What happens on a retry?** Repeating a failed resuming request can make server tools run a second time. A retry policy should account for both the additional charge and the repeated tool execution.